The content-strategy skill in Anthropic's Small Business plugin instructs Claude to cross-check stock before any product goes on the push list, the part of the sales brief naming products to promote. The skill says the inventory check "matters more than it looks" and explains why with an illustrative case: a brief that recommends pushing a product with eleven units left creates a campaign that sells out in two days and disappoints everyone it reached. Inventory on hand is among the data the skill pulls from Shopify.